**Forwarding bash's own wording for missing programs and blocked files**

When the shell refuses a request because a program is absent or a path is off limits, its complaint already says what went wrong. An application implementing Claude's bash tool can hand that text back. A blocked path yields a line like "bash: /root/sensitive-file: Permission denied". A nonexistent command yields the line in the block below. In both cases the text fills the `content` field of a `tool_result`, and `is_error` is set to `true` so the call counts as failed.

```json
{"type": "tool_result", "tool_use_id": "toolu_01A09q90qw90lq917835lq9", "content": "bash: nonexistentcommand: command not found", "is_error": true}
```